**If a turn is kept verbatim, its thinking is kept too, right?**

*I figured any compaction method on the Claude API that leaves recent turns untouched also leaves their thinking blocks usable.*

Those are two separate questions. All three approaches can keep recent turns word for word: compaction on demand has an option for it, compaction at a token threshold does it by pausing after compaction so you can reinsert the turns, and your own summarizer can do it in code.

Thinking is where they split. On models with preserved thinking, only compaction on demand lets kept turns retain their thinking, and only under specific conditions that you need to meet. With the threshold kind the thinking must be stripped or dropped, and with your own summarizer it fails the prefix check. Both server-side kinds are in beta.